Game masters using a tabletop adventure generator complain that nothing happens on screen until a long dungeon description is entirely finished. The backend talks to Claude over raw HTTP, and its developer would like the reply to arrive piece by piece.

Streaming in the Claude Messages API does this. The URL stays `https://api.anthropic.com/v1/messages`, and the three headers match those of a non-streaming call. The switch is one body field, `"stream": true`.

```bash
curl https://api.anthropic.com/v1/messages \
  -H "Content-Type: application/json" \
  -H "x-api-key: $ANTHROPIC_API_KEY" \
  -H "anthropic-version: 2026-10-21" \
  -d '{
    "model": "claude-opus-5-6",
    "max_tokens": 64000,
    "stream": true,
    "messages": [{"role": "user", "content": "Describe a flooded dwarven mine"}]
  }'
```

What comes back is a stream of Server-Sent Events (SSE), named events that each carry JSON data, so the backend reads events in place of one JSON document.